Claude Desktop on 3P, the setup where Claude Desktop routes inference through a third-party provider, saves Claude's output in two places on the user's computer. Artifacts and scheduled-task results are written to `~/Claude/` in the user's home directory. In Claude Cowork sessions, files that Claude creates in a project are saved in that project's folders.